**A consequential click in the middle of a turn**

Consider a turn in which Claude clicks a message field, types a note, and then presses Enter to send it. The third call is the one with real consequences, and it arrives together with the first two. Messaging, like purchasing, modifying an account, or accepting terms, should wait for a person's confirmation. To catch such a call wherever it lands in the sequence, the executor performs its check before every call it runs. This is the human confirmation precaution for the Claude API's browser use tool (`browser_toolset_20260801`).